**Turning a folder of documents into a cited summary**

Summarizing many documents with correct citations is a multistep job that involves no scripts, yet an Agent Skill can still guide Claude through it with a checklist. Claude reviews each document in the `sources/` directory, looks for recurring themes, confirms that every major claim appears in the material, and organizes the findings by theme. The last step checks that each claim references the right document, and incomplete citations mean repeating the work from the cross-referencing step. This example is the research synthesis workflow, and the same checklist pattern suits any complex process with several steps.